Marta maintains a Kotlin backend for a sailing club and has a function that fetches storm warnings. She keeps pasting its output into Claude by hand and wants Claude to call it instead.

A Model Context Protocol (MCP) tool fits, since tools are functions the LLM can call with user approval. In the MCP Kotlin SDK, she registers one on her `Server` instance with `server.addTool`, passing a `name`, a `description` and an `inputSchema`. The trailing lambda is the tool execution handler: it runs the logic and returns a `CallToolResult`.

```kotlin
server.addTool(
    name = "get_alerts",
    description = "Get weather alerts for a US state. Input is a two-letter US state code (e.g. CA, NY)",
    inputSchema = ToolSchema(
        properties = buildJsonObject {
            putJsonObject("state") {
                put("type", "string")
                put("description", "Two-letter US state code (e.g. CA, NY)")
            }
        },
        required = listOf("state"),
    ),
) { request ->
    val state = request.arguments?.get("state")?.jsonPrimitive?.content
        ?: return@addTool CallToolResult(
            content = listOf(TextContent("The 'state' parameter is required.")),
            isError = true,
        )

    val alerts = httpClient.getAlerts(state)
    CallToolResult(content = alerts.map { TextContent(it) })
}
```

Here `httpClient.getAlerts` is her own helper returning a `List<String>`. A server on Kotlin SDK 0.16.0 uses protocol version 2025-11-25, so clients supporting only 2026-07-28 cannot connect.